# Light and dark palettes compared: Claude for Manufacturing artifact style

The Claude for Manufacturing plugin's style guide, `shared/artifact-style.md`, gives each color token (a CSS custom property) one value for light mode and another for dark mode. The token names stay the same in both.

| Token | Role | Light | Dark |
|---|---|---|---|
| `--ink` | primary text | `#1A1D21` | `#E8EAEC` |
| `--paper` | page background | `#F2F3F5` | `#15181B` |
| `--paper-raised` | card surfaces | `#FFFFFF` | `#1D2126` |
| `--line` | hairline borders and rules | `#D6D9DD` | `#2E343A` |
| `--accent` | primary accent | `#1F5C8B` | `#6BA8D4` |
| `--accent-soft` | tint for pills and highlights | `#E4EDF4` | `#1B2C39` |

In light mode the guide describes the ink as graphite, the paper as cool grey and the accent as drawing blue.

A second group of tokens is semantic: the names `--good`, `--warn` and `--critical` describe a status, and each has a `-soft` tint variant. The guide says these are never repurposed as branding.

| Token | Light | Dark |
|---|---|---|
| `--good` | `#2E7248` | `#6FBF88` |
| `--good-soft` | `#E3EFE7` | `#1B2E22` |
| `--warn` | `#A8641A` | `#D9A15C` |
| `--warn-soft` | `#F7EBDA` | `#33271A` |
| `--critical` | `#A93226` | `#DE8378` |
| `--critical-soft` | `#F9E9E7` | `#35201E` |

The two palettes also differ in where they are declared. Light values appear once, on `:root`. Dark values appear in two places with identical contents. The first is inside `@media (prefers-color-scheme: dark)`, using the selector `:root:not([data-theme="light"])`, which leaves out a root element whose `data-theme` is `light`. The second is the selector `:root[data-theme="dark"]`, which sits outside the media query.